# Worked example: a skill-bundle plugin entry for Claude Code

Suppose a repository at `https://github.com/example-org/sdk.git` ships three skills under `packages/agent-skills`. Each skill is a directory with a `SKILL.md` file, and the repository has no `.claude-plugin/plugin.json` manifest. In this situation the marketplace entry can declare the skills directly, which makes it a skill-bundle plugin. The README of anthropics/claude-plugins-official gives this template:

```json
{
  "name": "example-bundle",
  "description": "Brief description of the bundled skills.",
  "author": { "name": "Author Name" },
  "category": "development",
  "source": {
    "source": "git-subdir",
    "url": "https://github.com/example-org/sdk.git",
    "path": "packages/agent-skills",
    "ref": "main",
    "sha": "<commit sha>"
  },
  "strict": false,
  "skills": [
    "./skill-a",
    "./skill-b",
    "./skill-c"
  ],
  "homepage": "https://github.com/example-org/sdk"
}
```

**Declaring the skills.** Two fields do this job: `"strict": false` and the explicit `skills` array.

**Locating the files.** The `source` object uses `"source": "git-subdir"` together with `url`, `path`, `ref` and `sha`. Each path in `skills` is relative to `source.path`, so `./skill-a` resolves to `packages/agent-skills/skill-a`, and that directory must contain a `SKILL.md`.

**Reaching deeper.** Paths are not limited to one level. If the skills were spread over several library subdirectories, an array such as `["./libA/skill-1", "./libB/skill-2"]` would expose a curated subset of them.

**Naming the result.** Claude Code registers each skill as `<plugin-name>:<skill-name>`. A skill named `skill-a` in this plugin becomes `example-bundle:skill-a`.

The template's remaining fields are `name`, `description`, `author`, `category` and `homepage`.